A platform engineer at a game studio runs on Google Cloud. She wants Claude to call Google's own APIs and also an internal dashboard service that sits behind Identity-Aware Proxy, and she has service account keys ready.

Claude Tag custom connectors, which link services outside the built-in connector list, offer two Google Cloud credential types:

* **GCP access token (with Service Account Key)** is for Google Cloud APIs. The proxy exchanges the service account key for an access token.
* **GCP IAP (with Service Account Key)** is for Google Cloud services behind Identity-Aware Proxy, such as her dashboard.

One warning applies to the access token type: if the connector covers Cloud Storage, signed URLs and downloads of large Go modules can fail.